A surf school's wave-report writer has two callers: a Python service that uses Anthropic's client SDK and a cURL smoke test. The developer holds one key from the Amazon Bedrock console and needs to know where it goes in each.

The key is a bearer token for Claude in Amazon Bedrock, and delivery depends on the caller. For the Python SDK, she sets an environment variable:

```bash
export AWS_BEARER_TOKEN_BEDROCK="<token>"
```

For a direct HTTP request, the token replaces signing and travels in either the `x-api-key` header or this one:

```
Authorization: Bearer <token>
```

The cURL test must also drop its request-signing parts, such as the `x-amz-security-token` header and the `--aws-sigv4` and `-u` options. AWS recommends signing with temporary AWS credentials whenever possible, so the token is best kept for software that can't sign requests.